The function list of a CAD plugin's assistant changes with each release. Planning to let `claude-opus-5-6` look functions up on demand, its developer sketches scripts to upload a catalog, refresh it and delete old copies.

With Claude Platform's tool search tool there is no stored catalog to manage. It is a server-side tool run by Anthropic: the tool definitions in the request are searched in memory for that call, and nothing is stored after the response. The feature is eligible for zero data retention (ZDR), with restrictions that apply to Covered Models.

Each Claude API request therefore carries the current definitions in full. The developer sends them in `tools`, marks the on-demand ones `defer_loading: true`, and includes a non-deferred search entry such as `{"type": "tool_search_tool_bm25_20251119", "name": "tool_search_tool_bm25"}`. Tool search is available on Claude 4.5 and later models.